**Handling a fenced or malformed JSON reply**

A reply wrapped in a Markdown code fence would break `json.loads`, so the vulnerability detection agent in the Claude Cookbook (April 22, 2026, Claude Agent SDK for Python) guards against it even though its prompt bans fences. After the reply is stripped into `raw`, these lines drop the opening fence line and everything from the last fence onward:

````python
if raw.startswith("```"):
    raw = raw.split("\n", 1)[1].rsplit("```", 1)[0]
````

If `json.loads(raw)` still fails, an `except json.JSONDecodeError` branch prints the error and the unparsed text. This cleanup follows the `query()` call of the report step.